Mei runs platform engineering for a company with several plugin marketplace repositories. She wants the same AI safety review in all of them today, though credentials will reach each repository over the coming weeks, and she would rather avoid long-lived keys.

The scan-plugins GitHub Action from anthropics/claude-plugins-community fits this rollout. It is bot-free and needs only Anthropic API auth, in one of two forms. One is an `ANTHROPIC_API_KEY` secret. The other is Workload Identity Federation, which exchanges the calling job's GitHub OIDC token for a short-lived access token, with no static key; it needs `id-token: write` on the job. With neither set, the AI review skips gracefully, so Mei can add the workflow everywhere and roll auth out incrementally.

```yaml
        with:
          anthropic-federation-rule-id: fdrl_...
          anthropic-organization-id: <org-uuid>
          anthropic-service-account-id: svac_...
```